Three casing styles account for how Anthropic's SDKs spell the accessor for Workload Identity Federation service accounts (`svac_...` identities) in the Admin API. PascalCase belongs to C# and Go, which both write `client.Organization.ServiceAccounts`. The camelCase group has TypeScript with `client.organization.serviceAccounts`, Java with `client.organization().serviceAccounts()`, and PHP with `$client->organization->serviceAccounts`. The snake_case form is found in Python as `client.organization.service_accounts` and in Rust as `client.organization().service_accounts()`.